During a launch-day rush of sign-ups, a résumé-polishing startup gets `429` replies from `auth.claude.com` that carry no string `error`. The team's loop sleeps one second and fires again, while a second service does nothing because it trusts its HTTP client to retry.

Both need changing. For the pushed authorization request (PAR) and token endpoints of Claude Platform OAuth, a Beta Service that can change, a `429` or `5xx` response of this kind is retried with backoff, and each wait must be at least as long as any `retry-after` header says. The retry should be sent by the app's own code, because an HTTP client's automatic retries might not run for such a response. Two cases are excluded: `501` means that Anthropic turned the endpoint off and isn't retried, and a failed refresh follows its own refresh-failure handling.